**`high` versus `xhigh` and `max` for one large Claude Fable 5.1 output**

`high` is the effort level Anthropic recommends starting from on Claude Fable 5.1, and it is the simplest choice when one request asks for a long deliverable. `xhigh` and `max` belong where a quality gain has been measured. At those two levels, `max` in particular, the model can think longer before it replies, and it might draft much of the deliverable in its thinking and then produce it a second time. The consequences are a longer wait and more output tokens.